**Seeing the real MCP tool call behind Claude's answer**

The answer printed by a plain `claude -p` run, which sends Claude Code one prompt without an interactive session, is Claude's summary of what an MCP tool returned. Confirming that the tool ran means looking at the call directly. Rerun the same prompt and append two flags, which go together because the streaming JSON format requires the verbose flag:

```bash
--output-format stream-json --verbose
```

With `--output-format stream-json` and `--verbose` both set, the tool call and its result appear in the output.